Being on Claude Enterprise isn't sufficient to break down usage and cost by claude.ai project or by a label such as `cost_code`. The organization also needs access to project tags, and that requirement holds even for a report grouped by project alone. With both conditions met, Usage and Cost Analytics API reports can be grouped by project or by project tag, each of which is a beta feature.